Auto Archive is a Superhuman Mail feature that moves low-priority emails out of the user's inbox. According to the plugin's Claude marketplace listing, it does so "without deleting them." Superhuman Mail is an email and calendar assistant for Gmail and Outlook, and Auto Archive is the third of its listed features for staying on top of email, after Auto Labels and Auto Drafts.